**Where do I click to add HubSpot to Claude Tag?**

*I have the token from our HubSpot private app but can't find where it goes. Could someone walk me through it?*

As an admin, follow these steps:

1. Open Organization settings > Claude Tag > Claude's connectors (https://claude.ai/admin-settings/claude-tag?access=connectors).
2. Click **Add** and select **HubSpot**.
3. Fill in the connect form, putting your token in "Claude's private app token". "Allowed websites" is preset to `api.hubapi.com`.
4. Click **Connect**, which saves the connector.

One caution before step 4: the first credential you add for a service from this tab is on in every workspace and channel as soon as it's saved. If you want narrower reach, look into where a new connector applies first.